# Which Command Starts Which Claude Quickstart?

The CLAUDE.md development guide in Anthropic's claude-quickstarts repository lists setup commands for three of its projects. The right ones depend on the project and, in one case, on the layout you want.

**If you are running the Customer Support Agent**, the Claude-powered support system, begin with `npm install` and then pick an interface:

- The full UI comes from `npm run dev`.
- A left sidebar comes from `npm run dev:left`.
- A right sidebar comes from `npm run dev:right`.
- Chat only comes from `npm run dev:chat`.

Linting uses `npm run lint`. The command `npm run build` builds the full UI, and package.json holds the build variants.

**If you are running the Financial Data Analyst**, which analyzes financial data via chat, the guide lists no layout choice. Dependencies come from `npm install`, the dev server from `npm run dev`, linting from `npm run lint` and the build from `npm run build`.

**If you are running the Computer-Use Demo**, in which Claude controls a desktop computer, the route is a shell script and Docker. Run `./setup.sh` to set up the environment, then `docker build . -t computer-use-demo:local` to produce the image, and launch it:

```bash
docker run -e ANTHROPIC_API_KEY=$ANTHROPIC_API_KEY -v $(pwd)/computer_use_demo:/home/computeruse/computer_use_demo/ -v $HOME/.anthropic:/home/computeruse/.anthropic -p 5900:5900 -p 8501:8501 -p 6080:6080 -p 8080:8080 -it computer-use-demo:local
```

The `-e` flag passes `ANTHROPIC_API_KEY` through. The two `-v` flags mount the demo's source folder and `$HOME/.anthropic`, and the four `-p` flags expose ports 5900, 8501, 6080 and 8080.